# Tracing the Claude API's OpenAI-compatible endpoint

The Claude API emits an OpenTelemetry span named `anthropic.chat.completions.create` for each authenticated request to its OpenAI-compatible endpoint, `POST /v1/chat/completions`. The span mirrors the API's `anthropic.messages.create` span, which covers Messages API requests, and departs from it only in its source, its children and a few attributes. Beneath it sits one `anthropic.model_request` span for each model request.

Four attributes are defined specifically for this span:

| Attribute | Type | Meaning |
| --- | --- | --- |
| `gen_ai.response.finish_reasons` | `string[]` | The response's `finish_reason`, for example `["stop"]` |
| `anthropic.request.id` | `string` | The value of the `x-request-id` response header |
| `gen_ai.response.time_to_first_chunk` | `double` | Seconds to the first chunk that has content or a tool use, on streaming responses only |
| `gen_ai.output.messages` | `string` | A content attribute that works as on `anthropic.messages.create`, limited to the text and tool uses that the endpoint returns |

`gen_ai.response.finish_reasons` is a replacement. The span carries it in place of both `anthropic.message.stop_reason` and `anthropic.message.stop_details.category`, so neither of those appears.

The remaining attributes reflect how the endpoint works. It translates each incoming request into a Messages API request, and any other attribute that comes from a request or response field records the Messages API value. That value can differ from what the application sent or received. When the endpoint converts the thinking type `enabled` to adaptive thinking, for example, `anthropic.thinking.type` reads `adaptive`, even though the application asked for `enabled`.